**I've got a script that waits for my Claude Message Batch to finish. I'm a bit nervous about hitting the same URL over and over. Is it OK to call it in a loop, or am I supposed to ask only once?**

Calling it in a loop is an intended use. The Claude API's Retrieve a Message Batch endpoint, `GET /v1/messages/batches/{message_batch_id}`, is idempotent, which means repeating the same request has no further effect beyond making it once. It can be used to poll for Message Batch completion.

Each call returns a `BetaMessageBatch` object, and fields such as `processing_status` and `request_counts` show where the batch stands. When your script moves on to collecting the results, it should make a request to the address in the `results_url` field of that response.